**Checking my understanding of the Claude for Office add-in: per-user `access_policies` from the bootstrap endpoint wipe out the manifest's rules for that user, and they aren't merged?**

That's correct. `access_policies` in the bootstrap response, which is the per-user JSON your hosted endpoint returns when the add-in starts, is the per-user layer of the manifest key with the same name. For that user it replaces the manifest's array and does not add to it, so any org-wide statements you still want applied must be repeated in the response.

Format matters too. The value is a native JSON array of allow/deny statements, and you pass it as a real array, not as a string containing JSON. The claude-for-msft-365-install plugin's bootstrap command describes both rules.